**Q: We lose leads when nobody replies quickly. How would Zapier for Sales reach out to them, and does it remind the rep to follow up afterward?**

The new-lead-follow-up component of the Zapier for Sales plugin handles the outreach and creates follow-up tasks. According to the Claude marketplace listing, it texts or emails new leads within minutes through Quo, Twilio, RingCentral or the CRM. It also creates follow-up tasks through Zapier in Follow Up Boss, HubSpot or Pipedrive. You can have it do this once or have it run for every new lead. Note that the task-creation part names those three systems specifically, while the plugin's overall description lists seven.